# Questions about actions that don't run in Claude Code auto mode

In auto mode, a classifier reviews Claude's actions instead of asking you. In many sessions the server performs that review. These answers cover several reasons an action may not run.

**Does the classifier trust a git remote I added a minute ago?**
No. Its trust covers your working directory and the remotes that were already configured for it at session start. Running `git remote add` or `git remote set-url` mid-session produces a remote that isn't trusted. Anything beyond that starting set counts as external until you configure trusted infrastructure.

**My hook adds an API token to commands. Will that keep working?**
It may not. Under server-side review, from February 16, 2027, an action may not run when a hook adds a secret to it, for example in a URL, a header, or a flag.

**How should the hook pass the token instead?**
For a Bash command that doesn't read any variables, have the hook set the secret as a variable at the start:

```bash
GH_TOKEN=<token> gh pr list
```

For other actions, or when the command still doesn't run in this form, change to another permission mode.

**Why is every checked action denied since I set `CLAUDE_CODE_AUTO_MODE_MODEL`?**
That variable, available in Claude Code v2.1.302 or later, names the classifier model. If your provider can't serve the model it names, the checks fail and Claude Code denies each action it checks. Remove the variable, or change it to a model that your provider serves.